**Q: Someone told me Rakuten gets a new specialist agent deployed in a week or less using Claude Managed Agents. Is that accurate, and are these only coding agents?**

The timing matches what Yusuke Kaji, General Manager of AI for Business at Rakuten, told Anthropic: "We deploy each specialist agent within a week." The agents were not limited to coding, though. Kaji said they managed long-running tasks in five areas: engineering, product, sales, marketing and finance. Their output included apps, proposal decks and spreadsheets, all generated in sandboxed environments. Rakuten built them on Claude Managed Agents, Anthropic's suite of composable APIs for building and deploying cloud-hosted agents at scale.